An agent on a self-hosted Claude Managed Agents server answers quick questions without trouble but fails whenever it writes a lengthy report. The server sits behind a model gateway. One question splits the diagnosis: are replies streamed? A yes points to buffering in the gateway, which should be switched off, with disabling streaming as the fallback. A no points to the read timeouts on the gateway and its proxies, which need to reach the value of `limits.model_call_timeout` (default 20 minutes).